**Q: Our plugin marketplace repo is in AWS CodeCommit, and its clone URL has no `.git` at the end. How do I add it to Claude Code?**

Declare it in settings rather than through `claude plugin marketplace add`. That command decides the source type from the shape of the address, and it would treat an unrecognized `https://` URL without `.git` as a `marketplace.json` to fetch.

For AWS CodeCommit, or any git host whose clone URLs lack the `.git` suffix, add the marketplace as a git entry in the `extraKnownMarketplaces` setting. Claude Code clones a git entry there regardless of whether its URL ends in `.git`.